While preparing a design review for a spreadsheet assistant, a developer cites Anthropic's detailed write-up on Claude Opus 5. A colleague asks where the part about Claude Sonnet 5 is, since the assistant calls that model too.

It is in a different document. Anthropic's system cards provide detailed documentation of Claude models, and these two models each have their own. The Claude Opus 5 System Card is at https://www.anthropic.com/claude-opus-5-system-card, and the Claude Sonnet 5 System Card is at https://www.anthropic.com/claude-sonnet-5-system-card.

The review should cite both links, one per model. This differs from version 5.6, where Claude Opus 5.6 and Claude Sonnet 5.6 share a card. The Model cards page of the Claude Platform documentation shows the two version 5 cards as separate entries.